Token costs for Claude API structured outputs include a small addition on the input side. When a request asks for schema-shaped output, Claude automatically receives an additional system prompt that explains the output format. The developer doesn't write or send this prompt, yet it raises the input token count slightly. It is neither free nor specially priced: its tokens cost what the tokens of any other system prompt cost.